**Q: Trying to automate service account setup in the Claude Console. I figured the admin key handles anything organization-level. Correct?**

Service accounts are one of the exceptions. In a Claude Console organization, only a token with the `org:admin` scope manages service accounts and federation. A Console Admin API key can't do either, even though it has no scopes to restrict it and otherwise manages things like members, workspaces, and Developer API keys through the Admin API.

The token is a short-lived credential that acts as a person or a service account. It suits a person at a terminal, or an automated job on a platform that has an identity provider. Run your service account and federation setup with that token in place of the key.